When Anthropic cannot rule out that a Claude organization has a customer-managed encryption key (CMEK), or has approved it for one, additions to its Claude Tag Bundles are refused while remove-only requests go through. The refusal from the Claude Tag API (beta, Claude Enterprise only) is `400` with `cmek_not_ruled_out`. Error handling should not read that code as meaning no key is in use: for an organization that does use CMEK, it is one of three responses to an add, the others being `403` `compliance_configuration_restricted` and `400` `cmek_operation_unsupported`.